Letting a Claude Managed Agents session reach a new host from an NVIDIA OpenShell sandbox calls for care about which programs inherit the access. A rule applies when either the program itself or one of its parent processes matches, so granting a host to `/usr/local/bin/ant` also grants it to the agent's shell. The quickstart in `anthropics/claude-quickstarts` advises giving every needed host a rule of its own and keeping the `binaries` list, along with the `access` or `rules` setting, as narrow as still works. These rules live in the quickstart's `policy.yaml`.